A team lead at a telecom company knows one of her specialist agents belongs to another department and is about to be rewritten. Nothing in the code shows that, and she wants to be asked before an automated refactor acts on it. The single-agent-loop skill in Anthropic's anthropics/single-agent-loop-kit repository sets up the roles for this: the person decides and Claude recommends, because the person knows things the code does not, such as who owns an agent, which failures hurt, and what is about to change.

Claude stops for a check-in at four points: after the audit, before a paid run that no earlier check-in covered, after the baseline, and after each change once it is compared. A change is one worklist row, so there is one check-in per change, not one per edit inside it.